How does an agent learn that a lookup needs an order number? A developer at a custom sneaker shop has the lookup code ready and needs to state which value it takes, what type it is, and that it can't be left out.

In Claude Managed Agents (beta), that belongs in the `input_schema` of a custom tool, which is a tool your own code runs. The schema describes the arguments and sits next to `type`, `name` and `description` in an entry of the agent's `tools`:

```json
{
  "type": "custom",
  "name": "get_order_status",
  "description": "Look up an order in the internal fulfillment system by order ID.",
  "input_schema": {
    "type": "object",
    "properties": {
      "order_id": { "type": "string", "description": "The order ID" }
    },
    "required": ["order_id"]
  }
}
```

Here `properties` defines `order_id` as a string, and `required` makes it mandatory. On a self-hosted sandbox, the worker must register a tool under the same `name`.